OKX-Global-ATK-Simple, a Claude marketplace plugin with a read-only connector to the OKX crypto exchange, can query real-time prices, order books, candlesticks, funding rates, open interest, mark/index prices and 70+ technical indicators. These queries span five kinds of market: spot, perpetual swaps, futures, options and tokenized stocks.